A logistics-software team is writing the check that decides which of its shipper clients can be offered zero data retention (ZDR) on Claude Platform. One engineer will test it on a laptop, and later it will run as an unattended job. They need to know how each should authenticate.

The end-customer eligibility check, which a platform runs on its own customers, names a credential for each case:

- **On a developer's own machine:** CLI sign-in.
- **For a workload:** a Workload Identity Federation token with the `workspace:developer` scope.

Either way, the credential needs the developer role or higher. The engineer therefore uses CLI sign-in while testing, after confirming that her role is at least developer. The unattended job gets a Workload Identity Federation token scoped to `workspace:developer`.